**Making sure the customer's profile is the credential in use**

A sandboxed agent can have a correct Linked billing profile and still authenticate with something else, because any other credential left in the sandbox may take precedence over the profile. In the Claude Platform OAuth beta, the fix is to leave the customer's access token as the only credential. For Claude Code, that means removing the `apiKeyHelper` setting and unsetting `CLAUDE_CODE_OAUTH_TOKEN`. The environment variables `ANTHROPIC_AUTH_TOKEN` and `ANTHROPIC_API_KEY` must go as well.